# Which cloud, which marking: tying a key to an EFS user profile

A customer of a platform company that uses Enterprise Frontier Safeguards (EFS, in beta on Claude Platform) can create their own encryption key in one of three clouds. Each cloud has its own way to record the customer's user profile ID, and each returns different details.

| Cloud | Where the user profile ID goes | What the customer sends back |
| --- | --- | --- |
| AWS KMS | The key policy's `StringEquals` block | The key's ARN |
| Google Cloud KMS | Label `anthropic-efs-user-profile`, in lowercase | The key's full resource name |
| Azure Key Vault | Tag `anthropic-efs-user-profile`, capitals kept | Vault URI, key name and tenant ID |

**If the key is in AWS KMS,** the customer changes two things in the standard guide. They leave the key unrestricted by workspace, and they substitute this block in the key policy:

```json
"StringEquals": {
  "kms:EncryptionContext:anthropic:org_uuid": ["<ORGANIZATION_UUID>"],
  "kms:EncryptionContext:anthropic:user_profile_id": ["<USER_PROFILE_ID>"]
}
```

**If the key is in Google Cloud KMS,** the extra label is added at the point where the guide adds the organization label, and its value is the ID converted to lowercase.

**If the key is in Azure Key Vault,** the extra tag is added where the guide adds the organization tag, and its value keeps the ID's capital letters.

Some rules apply to all three clouds. The organization ID the customer supplies is the platform company's, whether or not the customer has an Anthropic organization of their own. The steps headed "In Claude" and those involving the Claude Console belong to the platform company, which is also the customer's point of contact wherever a guide says to contact Anthropic.